**Design note: a memory backend for a shared writing assistant**

*Goal.* Several writers use one assistant built on the Claude API with the TypeScript SDK. Each writer wants style preferences to be available in later conversations, so the design uses the memory tool.

*Who stores the files.* Our application does. The memory tool runs on the client side, which leaves storage under the control of our own implementation. The TypeScript SDK has helpers for writing this backend, and so do the Python, Java and C# SDKs if a service is later ported to one of those languages.

*Command coverage.* Claude works with files under `/memories`. Our handlers, the code that performs each requested operation, cover the full command set: `view`, `create`, `str_replace`, `insert`, `delete` and `rename`.

*Isolation between writers.* The reference implementations ship without built-in access control, so copying one would not separate our users. Two measures are added in the handlers. Each request is authenticated, and each writer gets a dedicated memory directory, so that a command issued for one writer touches only that writer's files.

*What may be written.* Style preferences such as tone and spelling conventions are the intended content. Secrets are excluded without exception: no tokens, passwords or API keys go into a memory file. The platform guidance on personal data is to be cautious with personally identifiable information and to check privacy regulations, GDPR and CCPA for example, before persisting user data.

*Review checklist.* Confirm that all six commands are handled, that authentication runs in every handler, and that directories are assigned per user.